While a `tool_result` with `status: "running"` sits in `messages`, the Claude Messages API expects the request to define that call's tool as a custom tool. The age of the result doesn't matter: a request whose latest message has no tool result can fail because of a running result sent earlier, and the error's path leads to that earlier block. The 400 message to look for includes `only when the call's tool is a custom tool that the request defines`.